**Choosing a measurement skill in Amazon Ads Optimizer – Automations.app**

Among the skills in Amazon Ads Optimizer – Automations.app, a plugin listed in the Claude marketplace, three deal with measuring advertising results. The right one depends on the question being asked. The descriptions below follow the plugin's listing.

*If the question is about efficiency and targets,* the skill to use is `amazon-ads-acos-roas`. ACoS stands for advertising cost of sales and ROAS for return on ad spend. The skill calculates and explains both measures for Amazon Ads, along with contribution-based targets. Its calculations use mature attributed sales.

*If the question is whether reported numbers agree,* the skill to use is `amazon-ads-attribution-qa`. Its job is reconciliation: it takes the sales and purchases that Amazon Ads reports and reconciles them across ad products, across totals and across attribution definitions, the rules that decide which sales are credited to an ad.

*If the question calls for a measurement plan in Amazon Marketing Cloud,* the skill to use is `amazon-ads-amc-measurement`, whose name shortens Amazon Marketing Cloud to "amc". What it produces is a measurement brief, and the listing describes those briefs as privacy-safe. The inputs it works from are authorized aggregate outputs and known datasets.

The verbs in the listing separate the three. `amazon-ads-acos-roas` calculates and explains, `amazon-ads-attribution-qa` reconciles, and `amazon-ads-amc-measurement` designs. An advertiser who wants a ROAS figure explained would turn to the first, one who sees sales totals that differ between ad products would turn to the second, and one who needs a brief for Amazon Marketing Cloud would turn to the third.